**Can I pull token usage for one Claude API key, and alongside it the usage that didn't go through any key?**

Both fit in one request to the beta endpoint `GET /v1/organizations/analytics/usage`. The `api_key_ids[]` filter takes tagged key IDs (`apikey_...`) and matches usage those keys authenticated, no matter which identity the usage is attributed to. Adding an empty entry, `api_key_ids[]=`, also matches usage that no API key authenticated.

```
GET /v1/organizations/analytics/usage?starting_at=2026-03-01T00:00:00Z&api_key_ids[]=apikey_...&api_key_ids[]=&group_by[]=api_key_id
```

Grouping with `group_by[]=api_key_id` keeps the two apart. Usage on your key appears under its ID, while the keyless usage comes back with a null `api_key_id`. The filter accepts up to 100 entries.